`terraform plan -refresh-only` reveals one particular outside change under the Anthropic Terraform provider: a federation rule that someone enabled in another workspace.

```bash
terraform plan -refresh-only
```

The command has a condition. It shows the change only if no `terraform apply` has run since the rule was enabled there. Run it on the same schedule as your regular `terraform plan` drift check.